A consultant builds the same Claude-powered chat feature for four clients, and each client buys its AI through a different cloud account. She wants one request design that she can point at each account.

The beta Create a Message endpoint of the Messages API covers this. Besides the direct Claude API at `https://api.anthropic.com/v1/messages`, Anthropic gives curl examples for cloud platforms including these four:

| Platform | Host | Authentication |
|---|---|---|
| Claude Platform on AWS | `aws-external-anthropic.$AWS_REGION.api.aws` | AWS SigV4 signing |
| Google Cloud, Anthropic managed | `claude.googleapis.com` | gcloud bearer token |
| Microsoft Foundry | `$ANTHROPIC_FOUNDRY_RESOURCE.services.ai.azure.com` | `api-key` header |
| Google Cloud, Google managed | `aiplatform.googleapis.com` | gcloud bearer token |

Her per-client settings therefore hold the URL and the credentials. Google-managed Google Cloud needs extra handling: the model `claude-opus-5-5` goes in the URL, and the API version goes in the JSON body as `"anthropic_version": "2026-10-21"`.